**How often was a plugin invoked, and which plugin was it?**

For a simple daily view of plugin activity, pair each plugin's name with the number of times it was invoked that day. The Claude API's beta endpoint `GET /v1/organizations/analytics/plugins` (Get Plugin Usage) supplies both: the invocation total as the number `invocation_count`, and the name as the string `plugin_name`. Not every name is a real plugin. Activity whose client sent no plugin name collects under `third-party`, and skills that the Claude desktop app adds to some sessions collect under `anthropic-skills`.